Aisha handles operations for a marketing agency on a Claude Team plan. She has staff signing in through OneLogin and now wants OneLogin to push new hires into Claude and remove people who leave. She is about to fill in the Provisioning tab of the Claude app in OneLogin.

What she is reaching for is SCIM provisioning, and a Team plan can't use it. With OneLogin, SCIM is available only on Enterprise plans and eligible Console organizations. On a Team plan, Aisha skips the SCIM step of the single sign-on (SSO) setup entirely and can use JIT provisioning instead.

The rest of her OneLogin setup still applies. She creates the app, configures SAML, maps the `email` attribute, assigns people in the Users tab, and has a test user complete an SSO login.